Organizations that have passed one of Anthropic's verification programs, the Cyber Verification Program being an example, can call a restricted counterpart of Claude Fable 5.2. It is priced the same per token, has identical limits and capabilities, and behaves the same in the API, down to checking edited history on all accounts. That counterpart is Claude Mythos 5.2, selected with `claude-mythos-5-2`. Unverified organizations get the same underlying model under `claude-fable-5-2`.